The restricted account screen in Claude lists each organization that is on hold. An organization is on hold when it has been paused because of unusual activity. A user whose own account is in good standing, but who belongs to such an organization, sees the pause noted on logging in to their Claude account. Clicking "Request a review" on an affected organization asks Anthropic's Safeguards team to take another look.